# Runbook: retiring an EFS customer-owned S3 bucket from the Claude Console

**Scope:** Enterprise Frontier Safeguards (EFS, in beta) with customer-owned storage, where Anthropic writes a workspace's Sealed Safety Data to your Amazon S3 bucket through IAM roles. Use this runbook to stop using that bucket entirely.

**Order of work:** workspaces first, draining second, access removal last.

**Consequence to confirm first:** once a workspace no longer sends Sealed Safety Data to your bucket, it leaves EFS.

## Stage 1: Take the bucket off every workspace

On each workspace's Data retention page, pick any card except **Enterprise Frontier Safeguards** and save. Be aware that the **Anthropic managed** card turns Anthropic Human Review back on by default.

## Stage 2: Hold while the bucket drains

When the last workspace is off, **Storage destinations** lists the bucket as **Draining**, the status for a bucket that a workspace used before and none uses now. The bucket and Anthropic's access both have to stay in place during this status. Waiting doesn't clear it. Delete the storage destination to end **Draining**.

**Gate:** move to stage 3 only when the delete has finished or your Anthropic account team tells you to proceed.

**Exception:** on Claude Platform on AWS, the bucket remains **Draining**. Plan on keeping both the bucket and Anthropic's access to it.

## Stage 3: Remove Anthropic's access

Access ends when the bucket's IAM roles are gone. Use whichever tool created them:

- **CloudFormation:** delete the bucket's stack.
- **Terraform:** run the removal command from the header of the bucket's Terraform file.
- **Your own tooling:** delete that bucket's IAM roles yourself.